**Arguments of `auth.mcp_oauth.refresh`**

`auth.mcp_oauth.refresh` is the token refresh block of an OAuth credential in the Anthropic Terraform provider's `anthropic_beta_vault_credential` resource. Once the block is present, four arguments are required: `client_id`, `refresh_token_wo`, `token_endpoint` and `token_endpoint_auth`. Three more are optional: `refresh_token_wo_version`, `resource` and `scope`. The example sets the four required arguments and one optional one.

```terraform
refresh = {
  client_id                = "example_client_id"
  refresh_token_wo         = "example_refresh_token"
  refresh_token_wo_version = 1
  token_endpoint           = "https://auth.example.com/token"
  token_endpoint_auth = {
    client_secret_basic = {
      client_secret_wo = "example_client_secret"
    }
  }
}
```